**Decision Guide: Changing Tools Mid-Conversation Under Preserved Thinking**

Claude models with preserved thinking (Claude Fable 5.1 and 5.2, Claude Mythos 5.1 and 5.2, Opus 5.5+, Sonnet 5.5+ and Claude Haiku 5.5) tie each `thinking` block to the tools and messages sent before it. A tool change can therefore invalidate earlier reasoning in the Claude API. Find your case below.

**You want to add or withdraw a tool.** Use the append-only form, meaning one that adds to the conversation without rewriting what was sent: `tool_addition` for a new tool and `tool_removal` for a retired one. The tool's entry stays in `tools`.

**You want a new description or schema under the same tool name.** The answer depends on a beta.

| Situation | Approach |
|---|---|
| `inline-tools-2026-09-15` beta in use | Send a `tool_addition` that carries the new definition |
| No beta, stale definition acceptable | Resend the first-sent bytes for as long as the conversation lasts |
| No beta, new text essential | Offer the changed definition under a different name |

**Only the order of `tools` has changed.** Do nothing. Reordering the array leaves the compared prefix intact, and so do `cache_control` markers, retries, server-side threshold compaction and context editing. Regenerating, rewinding, branching, restoring a checkpoint and resubmitting an edited latest turn are harmless to the check as well.

Tool-set changes and rebuilt same-name definitions are classed as tier 2, the fixable tier. Two other habits share that tier: a per-turn reminder that is inserted and later stripped, and tail state that is re-rendered on every turn. All four call for an append-only remedy, which for tail state means appending new turns.